Linking a Windows C++ app against Zoom's Meeting SDK takes two linker settings in Visual Studio, as laid out by the `zoom-meeting-sdk-windows` skill of the partner-built Zoom plugin. One says where to look: Linker → General → Additional Library Directories is set to `$(SolutionDir)SDK\$(PlatformTarget)\lib`. The other says which file to link, and it goes under Linker → Input → Additional Dependencies:

```
sdk.lib
```